A logistics company extracts shipment details from emails through Amazon Bedrock, using one unchanging JSON schema. When the nightly job fires all its requests at once, many fail with 529. The developer assumed a single schema would keep compilation trouble away.

With JSON outputs, the structured outputs feature that makes Claude's response follow a schema, compilation happens before Claude runs. It can fail with a 429 `rate_limit_error` or a 529 `overloaded_error`; on Bedrock, running out of compile time also returns 529. Three kinds of request are more likely to see these errors, even with one schema:

- Requests on Amazon Bedrock or Claude Models on Google Cloud (Google managed)
- Requests from an organization that has HIPAA readiness enabled
- Requests in a workspace with a customer-managed encryption key

His job is in the first group, so he should send the requests more slowly and retry failures later.